**Q: Two naming questions on the claude-for-manufacturing workbook. Can I call my maintenance ticket column `work_order`, and is a part's revision lost when keys are normalized?**

The answer to both is no. In the consolidated dataset that the `data-consolidate` skill emits, the maintenance ticket column is `maintenance_wo`. It is a required string on the `maintenance_work_orders` tab, and the contract says it is never named `work_order`. Production work orders have their own key, `production_wo`. The revision is kept in a column named `part_revision`, a string that may be null. Keys are normalized through a documented ladder of steps, and when rung 5 of that ladder strips the revision, `part_revision` preserves it.